The house style of Claude Sonnet 5 is the consistent default look that the model might settle into when a frontend or design brief is open-ended. Whether that is a problem depends on the project. Some briefs read well in it. Dashboards, developer tools, fintech, healthcare, and enterprise apps are the categories where the default style can be a poor fit.